To price custom cabinets, a woodworking shop's quoting assistant has Claude write short scripts that the app runs. Whatever a script prints comes back as a tool result, and the Claude API's web fetch tool treats any address in it as fetchable by default. The shop wants that route closed. An `"except"` filter in `url_sources`, the parameter that governs where fetchable URLs may come from, removes that one tool. The `run_code` definition stays in the same `tools` array:

```json
{
  "tools": [
    {
      "type": "web_fetch_20260318",
      "name": "web_fetch",
      "url_sources": {
        "client_tool_results": {
          "type": "except",
          "tools": [{ "type": "tool_reference", "name": "run_code" }]
        }
      }
    },
    {
      "name": "run_code",
      "description": "Run Python code and return its output",
      "input_schema": {
        "type": "object",
        "properties": { "code": { "type": "string" } },
        "required": ["code"]
      }
    }
  ]
}
```

Other client tools may echo Claude's text too, for instance in an error message. Setting `"client_tool_results": {"type": "none"}` excludes them all. Microsoft Foundry deployments hosted on Azure support only `web_fetch_20250910`, which also accepts `url_sources`.